"Same family, same off switch" was the assumption behind a laundromat chain's text-message assistant. Its code sends `thinking: {"type": "disabled"}` to whichever Sonnet model is configured. That worked on Claude Sonnet 5 and produced a 400 error on Claude Sonnet 5.5.

The three models treat adaptive thinking, the mode in which Claude determines when and how much to think, in three ways:

* **Claude Sonnet 5 (`claude-sonnet-5`):** It is on by default, and `{"type": "disabled"}` turns it off.
* **Claude Sonnet 5.5 (`claude-sonnet-5-5`):** It is on by default, and `disabled` returns a 400 error. Sending `{"type": "between_tools"}` at `high` effort or below turns off the thinking that comes ahead of the response.
* **Claude Sonnet 5.6 (`claude-sonnet-5-6`):** It is always on, and a request can't turn it off.

The assistant needs a per-model lookup for the `thinking` value. On Sonnet 5.6, the remaining control is `effort` in `output_config`.